One typo in a profile name plays out in two ways in the Anthropic CLI (`ant`). An install older than 2.17.0 skips the missing profile silently, ignores the active profile, and, lacking any key, token, federation or platform settings, calls the Claude API with no credential. An install at 2.17.0 or later treats the missing profile as an error, except when `ANTHROPIC_API_KEY` or `ANTHROPIC_AUTH_TOKEN` is set. Both behaviors concern the name held in `ANTHROPIC_PROFILE`.